Calling the Claude API from an SDK without passing any credential in code works after you have run `ant auth login`. Construct the client with no arguments and it picks up the stored access token, as the `ant` CLI itself does. Java developers get this behavior through `fromEnv()`. Check that `ANTHROPIC_API_KEY` is unset, since both tools prefer that variable to the sign-in.